**Seeing the person behind a usage row**

A name, an email address, a `user_...` ID and a true-or-false `deleted` flag describe a user in the sample output of Get Token Usage By Dimension, the Claude API's beta endpoint `GET /v1/organizations/analytics/usage`. The sample shows `name` as `"Jane Doe"`, `email_address` as `"user@example.com"`, `user_id` as `"user_01WxYzAbCdEfGhJkMnPqRsTu"` and `deleted` as `false`. Per-identity values are requested with `group_by[]=actor`. They come back in `group.actor`, where `type: "user_actor"` marks the identity as a user.